**Sticky routing: effect, settings and limits**

Sticky routing takes effect once a fallback model has answered in a conversation that uses server-side fallback, the Claude API beta for retrying refused requests. Later requests for that conversation that set `fallbacks` are sent directly to the fallback model, under the settings of its entry in `fallbacks`. The requested model neither runs nor is billed. The routing is best effort, so the requested model can run again at any time and code must accept either result.